**I copied a `bedrock_mantle` client into my Rust project and figured it serves every Claude model on Bedrock. I plan to use Claude Opus 5.6. Am I set?**

Not with that module. The Claude API Rust SDK has both `anthropic::platforms::bedrock_mantle` and `anthropic::platforms::bedrock` for Amazon Bedrock, and the model determines which you need. Models available only on `bedrock-runtime` require the `bedrock` module, and Claude Opus 5.6 is one of them.

Switch your client to `anthropic::platforms::bedrock`. Its setup is shown in the installed crate's `src/platforms/bedrock/mod.rs`. Start from that module's `Client::from_env()` or `ClientBuilder::from_env()` so that your default AWS credentials are found, because `Client::builder()` doesn't look for any.